**The `claude_code.pull_request.count` metric**

`claude_code.pull_request.count` is an OpenTelemetry (OTel) metric from Claude Code that counts created pull requests and merge requests (PRs/MRs). Claude Code 2.1.129, released on May 6, 2026, widened what it covers: PRs and MRs created via MCP tools were counted from then on, where previously only those created by shell commands were.